**`streamable-http` as an MCP server type in Claude Code**

`streamable-http` is an accepted value of the `type` field in JSON configuration for Model Context Protocol (MCP) servers, and Claude Code treats it as an alias for `http`. The alias works in `.mcp.json`, in `~/.claude.json`, and with `claude mcp add-json`. It is the name that the MCP specification gives this transport, so a configuration copied from a server's documentation needs no modification.